**Where's the total cost of a Managed Agents session? I've been maintaining a price table in my code and I'm tired of updating it.**

Retrieve the session and read its `usage.list_cost`. That value is the session's total token cost at public list rates, computed server-side, so your headline number needs no rate table. With the Python SDK's beta API:

```python
session_usage = client.beta.sessions.retrieve(session_id, betas=BETAS).usage
total = float(session_usage.list_cost.amount) / 100
print(f"total cost: ${total:.2f}")
```

`BETAS` holds the beta flags, and the division is there because `amount` is in cents. For a multi-agent session, this total covers the orchestrator and its workers together. A price table remains useful only for what-if questions the API can't answer, such as re-pricing the same tokens at a different model's rates.